**A voice reference is an anchor, not the soundtrack**

Every segment of a voice-matched Seedance 2.0 R2V (reference-to-video) video generates its own dialogue audio. The clip supplied through `audio_urls`, or through `--reference-audio` in the QuickDesign CLI, serves only as an anchor for the voice character. For that reason the QuickDesign skill's voice-continuity reference states that passing reference audio does not remove the need to keep audio generation enabled with `--generate-audio`.